**Skill and plugin names in the Claude Enterprise Analytics API**

The Claude Enterprise Analytics API does not get the names of some skills and plugins that Anthropic did not make, such as an organization's own, for chats reached by the session counting change of November 20, 2026. Three endpoints show the effect:

- List User Activity: `distinct_skills_used_count` can leave out these skills, so its total across the `chat` and `sessions` objects can be lower.
- Get Skill Usage: spend can leave out these chats, so `estimated_overage_spend` can be lower and `attributed_list_price` can be lower or `null`.
- Get Plugin Usage: these plugins can appear under the `plugin_name` value `third-party`.